Soon after adding a Claude client to a large Rust workspace, Jonas notices that unrelated JSON code is compiled with options nobody on the team chose. The explanation is feature unification: Cargo unifies features, so an option that one crate enables on a shared dependency also applies to the other crates that use it.

Anthropic's Rust SDK, the `anthropic` crate (public beta), always enables two serde_json features, `preserve_order` and `float_roundtrip`, and both affect his other dependencies. No setting of the crate's own features turns them off. The crate's default `log` feature reaches other dependencies in the same way. It enables tracing's `log`, which forwards the crate's events to the `log` crate if no `tracing` subscriber is installed. Unlike the serde_json options, `log` is optional and can be left out with `--no-default-features`.